**When a JetBrains IDE can't find `claude`**

Sometimes the Claude Code CLI is present on a machine but sits somewhere the JetBrains IDE doesn't look. The fix is to give the Claude Code plugin the full path to the executable, for example `/usr/local/bin/claude`. The field for that path is **Claude command**, found under **Settings → Tools → Claude Code [Beta]**. The sign that `claude` is absent from the PATH is a plugin notification that reads "Cannot launch Claude Code".